`data_refreshed_at` in an Analytics API response to a Claude for Government tenant usage key (beta) is a midnight UTC timestamp, or `null` when no day in the range is readable yet. Once its value is at or after the `ending_at` that was sent, the response includes every day in the range.

```json
"data_refreshed_at": "2026-11-07T00:00:00Z"
```

This value covers a request with `ending_at=2026-11-01T00:00:00Z`. A day's figures can still rise afterward, so keep a copy of any figures that you report.